**Q: One of my tools is crossed out in the MCP Inspector's sidebar under "Excluded (SEP-2243)". I figured a bad header name would just be ignored. Why is the whole tool out?**

An invalid `x-mcp-header` annotation costs you the whole tool. That annotation, from SEP-2243, asks a Streamable HTTP client to mirror an argument into an `Mcp-Param-*` header, and a conforming MCP client MUST drop from `tools/list` any tool whose annotation is invalid. A header name of `"Bad Header"` is an example: the space makes it an invalid RFC 9110 token.

The Inspector doesn't silently hide such a tool. It strikes it through in the Tools sidebar under that divider, and hovering shows the reason. To see a known case, run `test-servers/configs/xmcpheader-modern-http.json` and look for `invalid_header_tool`.